**The points on the chart add up short**

Some jobs in a supplier-lookup agent cost far more than others, and its developer studies Anthropic's WideSearch chart of how cost concentrates across runs. She counts 59 runs where she expected 60 and suspects a misprint.

The count is correct. The cost-concentration chart in Anthropic's cost-optimization guide for Claude Platform comes from its own experiment, separate from the main 200-problem WideSearch runs. It used 20 problems with 3 runs each, took place on August 3 to 4, 2026, and was costed from per-request billing records. One of the 60 runs had no cost recorded with its result, so it was left out. That run was billed $10.91 USD of the $432.31 USD total.

When citing the chart, she should describe it as 59 of 60 runs on 20 web-research problems and avoid attributing it to the larger August 1 to 2 runs.